**C# developer here. `Model not found` keeps coming back from Claude in Microsoft Foundry, and I've triple-checked my spelling. What else could be wrong?**

Three checks apply to `Model not found` and to its sibling `Deployment not found`:

1. **Deployment:** confirm that you have actually deployed the model in Foundry.
2. **Name:** the `Model` field in C# (also `Model` in Go, and `model` elsewhere) must hold the deployment name. By default that name equals the model ID, such as `claude-opus-5-6`. If someone chose a custom name in the Foundry portal, send the custom name, since a correctly spelled model ID may not match it.
3. **Region:** verify that the model or deployment is available in your Azure region.